Luis manages a restaurant group's operations channel, where Claude has been set to respond only when mentioned. His developer has warned him that adopting the channel in Terraform can wipe settings that the file omits, and Luis wonders whether Claude will start joining in differently.

This setting is the exception. How Claude takes part in a Claude Tag channel is controlled by `reply_mode`, whose options are `automatic`, `mention_only`, `always_awake` and `thread`. With the `anthropic_beta_claude_tag_slack_channel` resource of the Anthropic Terraform provider (public beta), `reply_mode` keeps its current value when `settings` leaves it out. The five settings that Terraform clears when omitted are `enabled`, `instructions`, `model`, `environment_id` and `guest_policy`.

A stored reply mode can be changed but never cleared. Removing it from the file therefore does not return the channel to Claude's default behavior; asking for `automatic` does.